To find out how people responded to a post on an organisation's social feed, Claude can retrieve the comments and replies under any post and analyze them. Reading and searching the feed is possible too, as is sending an organisation message, published or scheduled, to everyone or to a targeted audience. These are the feed and messaging features of the Oneteam connector for the Oneteam Employee Experience Platform, whose tool list has `get_message_comments`, `get_feed_messages` and `create_organisation_message`.